**Q: Google managed or Anthropic managed: does the choice change which Claude models can run the SDK browser and computer toolsets on Google Cloud?**

It makes no difference to the model list. Claude Models on Google Cloud (Anthropic managed) and Claude Models on Google Cloud (Google managed) both match the Claude API, and so does Microsoft Foundry (hosted on Anthropic). On each one, the browser and computer toolsets in the Python and TypeScript SDKs are in beta through the Messages API for 14 models: Claude Fable 5.2, 5.1 and 5; Claude Mythos 5.2, 5.1 and 5; Claude Opus 5.6, 5.5, 5 and 4.8; Claude Sonnet 5.6, 5.5 and 5; and Claude Haiku 5.5. Microsoft Foundry (hosted on Azure) is a separate case with a shorter list.